A teenager's idea for a football management game stayed with Rye Smith for years, and Smith went back to it repeatedly over that time. What finally turned the idea into a real game was Claude, according to the description of a Code with Claude session devoted to the project. The game that came out of that long-held idea is called Manager 11.